The Sourcegraph connector is an integration listed in the Claude marketplace on claude.com. It connects Claude to Sourcegraph's code intelligence APIs, the programming interfaces through which Sourcegraph offers code search and navigation. The listing sums up what the connector is for in a single line: "Give Claude full enterprise-scale codebase context." An "Add to Claude" link appears on the listing page.